The Summary-First Convention in the /alts-brief skill of Anthropic's Claude for Financial Advisors plugin governs the chat reply that follows the written brief. The reply opens with the same Executive Summary sentences that open the brief, not a second summary written for chat, and then closes. The position table and the flags stay in the file. The close is one short set with nothing between its parts: two to four directions to go deeper, the format question about converting to .docx or .pdf, and the brief's "For the advisor" questions asked again.